A data engineer at a museum is designing a table that mirrors the agent memory her team keeps on Amazon Bedrock. She has been guessing column names from a colleague's screenshot and wants the real list.

The beta List Memory Stores (Amazon Bedrock) endpoint of the Claude API, `GET /anthropic/v1/memory_stores`, returns one item per memory store, a Managed Agents resource that attaches to a session. Every item has eight fields: `type` (always `"memory_store"`), `id`, `name` (a human-readable name for the store), `created_at`, `updated_at`, `archived_at`, `created_by_me` and `resource_arn`.

```json
{
  "id": "memstore_01Wf3kQ8tZxB2mVr7HcJ4aNd",
  "archived_at": null,
  "created_at": "2026-03-15T10:00:00Z",
  "created_by_me": true,
  "name": "User Preferences",
  "resource_arn": null,
  "type": "memory_store",
  "updated_at": "2026-03-15T10:00:00Z"
}
```

Two of her columns must allow nulls: `archived_at` is null for a store that hasn't been archived, and `resource_arn` is null for a store created without one.